An engineer at an accounting software firm generates tool names automatically by joining the module, resource, action, and filter together. The script produces names like this one:

```
accounting_receivables_customer_invoices_list_overdue_by_region_and_quarter
```

The firm is about to submit the server to Anthropic's directory as an MCP connector, which is a server that exposes tools for Claude to call.

That name is too long. Tool names in a connector submitted to the directory must be 64 characters or fewer, and the rule applies to every tool the server exposes. The engineer can rename this tool to something like `list_overdue_invoices` and add a length check to the script so that no generated name exceeds 64 characters. The detail dropped from the name fits in the tool's description, which should state precisely what the tool does and when to invoke it.